A Windows administrator hears that Claude Code quits immediately on one employee's laptop. The employee is puzzled, because settings exist in his own per-user part of the registry. The company enforces organization sign-in, and the explanation is a change in Claude Code 2.1.247.

From that version, organization sign-in enforcement makes Claude Code exit at start when the administrator's managed settings cannot be read. This holds even if host-supplied settings or per-user Windows registry settings exist, so neither of those stands in for the administrator's managed settings. Adding more values to the employee's registry entries will not change the outcome. The thing for the administrator to check is whether Claude Code can read the managed settings on that laptop.